`server_tools` is part of each model's `capabilities` object in the Claude Models API, and it reports whether the model accepts the web search and code execution tools. Other server tools, such as web fetch, are outside its scope. `server_tools.web_search.supported` and `server_tools.code_execution.supported` are each `true` when the model accepts at least one version of the tool in question, which need not be every version. `server_tools.supported` is `true` when at least one of those two tools is accepted.